`max_uses` on Claude's web search tool in the Messages API produces one of two outcomes when Claude tries to search past it. For a direct call, the `web_search_tool_result` block is an error whose code is `max_uses_exceeded`. For a call made from code execution, which is how dynamic filtering runs on `web_search_20260209` and later to filter results before they reach the context window, the code execution run ends with an error.